A product designer is sketching an internal dashboard with a green or red dot to show whether each role can use a Claude connector. Two colours are too few. The data comes from List Connector RBAC Roles (`GET /v1/organizations/connectors/{connector_id}/rbac_roles`), where each role-based access control role has a `permission` with five possible values:

- `allow`: members need not approve each tool call.
- `ask`: members approve tool calls.
- `blocked`: the role does not grant the connector.
- `custom`: the role grants some of the connector's tools individually.
- `unknown`: the endpoint did not read the role's grants, which is different from `blocked`.

The endpoint belongs to the beta Connectors API and needs the header `anthropic-beta: ce-connectors-2026-09-16`. It serves Claude Enterprise organizations only, not Claude Console organizations or those with HIPAA readiness enabled.